`LanguageModelSession`, `@Generable`, `Transcript` and `Tool` are part of Apple's Foundation Models framework, and Apple's Foundation Models documentation at https://developer.apple.com/documentation/foundationmodels covers them along with the rest of the framework surface. Claude for Foundation Models, the beta Swift package that plugs Claude into the framework, works with these names. The Messages API underneath the package is described separately, in the Claude API reference.